**Our Go worker fails work items with `ErrSessionMemoryNoToken`. What token is it missing?**

It is missing the work item's per-session secret, the `Secret` field in Go and C# and `secret` elsewhere. This Go error corresponds to the worker log message `the work item carried no sessions token`, a memory store failure on self-hosted Claude Managed Agents (beta) that also fails the work item.

Two causes are possible. Your code may not have forwarded the secret to the worker, or memory stores on self-hosted sandboxes may not be enabled for your organization.

Start by forwarding the work item's secret to the worker that runs the session. If your worker both polls for work and runs sessions in a single process and the message still appears, contact support.